# Briefing: Preventing and Diagnosing MCP Server Failures in Claude Code Plugins

This briefing collects the advice that the plugin-dev plugin's mcp-integration reference gives for two kinds of Model Context Protocol (MCP) server: stdio servers, which are local child processes that communicate over stdin and stdout, and SSE (Server-Sent Events) servers, which are hosted and stream events over HTTP.

**Preventing stdio problems.** Paths should be absolute or built on `${CLAUDE_PLUGIN_ROOT}`. Configuration should arrive through args or env, not stdin. Crashes should be handled gracefully. Logs go to stderr, since stdout carries the MCP protocol.

**A stdio server won't start.** Confirm that the command exists and is executable, that file paths are correct and that permissions are in order, then read the `claude --debug` logs.

**A stdio server starts but communication fails.** Make sure the server uses stdin and stdout correctly, search for stray print or console.log statements, and verify the JSON-RPC format.

**Preventing SSE problems.** The reference says to always use HTTPS and never HTTP. OAuth should handle authentication when it is available, tokens belong in environment variables, connection failures should be handled gracefully, and the required OAuth scopes should be documented.

**An SSE connection is refused.** Four things need checking: whether the URL is correct and accessible, whether the HTTPS certificate is valid, network connectivity, and firewall settings.

**OAuth fails on an SSE server.** The suggested remedies are clearing cached tokens, checking the OAuth scopes, verifying redirect URLs and re-authenticating.